**Rolling out a new agent from a release pipeline**

Every merge to the main branch of a bike-repair chat app is supposed to push the latest agent configuration, but the pipeline's call comes back with HTTP 403. The pipeline's identity was granted `roles/claude.viewer`.

Claude Models on Google Cloud (Anthropic managed) checks one Google Cloud IAM permission per API route, and the agent write permissions sit only in `roles/claude.user` and `roles/claude.admin`:

- `agents.create` authorizes `POST /v1/agents`.
- `agents.update` authorizes `POST /v1/agents/{agent_id}`.
- `agents.archive` authorizes `POST /v1/agents/{agent_id}/archive`.

Granting `roles/claude.user` on the Google Cloud project lets the pipeline make all three calls. If the pipeline also has a step for retiring agents, that step should call the archive route, because an agent can be archived but cannot be deleted under any role.